**Three client tools that need no special cache handling**

Not every tool in a Claude API request brings an extra prompt caching rule to learn. Three standard client tools have no particular caching interaction at all: text editor, bash and memory. For an application that gives Claude the memory tool, cache planning comes down to the common rules, such as putting a `cache_control` breakpoint on the last tool definition and leaving tool definitions unmodified, since modifying them invalidates the tools, system and messages caches.